A language-learning app is moving its conversation feature from testing to launch. Its Python deploy job should allow more requests and drop the special cap on input tokens, which someone has so far edited by hand in the Claude Console.

With the Rate Limits API, part of the Admin API, one Python SDK call does both. The rate limit ID, which identifies the group being changed, is positional, and `workspace_id` is a keyword argument:

```python
client = anthropic.Anthropic()

entry = client.organization.workspaces.rate_limits.update(
    "rlt_01NwFawrTvAijwqn8AjKVBPS",
    workspace_id="wrkspc_01JwQvzr7rXLA5AGx3HKfFUJ",
    limits=[
        {"type": "requests_per_minute", "value": 2000},
        {"type": "input_tokens_per_minute", "value": None},
    ],
)
```

Requests per minute become 2,000. `None` clears the workspace's input-tokens-per-minute override, so the organization's value applies again. The call needs Admin API credentials, uses IDs from your own organization, and isn't available on Claude Platform on AWS.